SEP-1577 (Sampling With Tools, created 2025-09-30) brought tool calling to sampling in the Model Context Protocol (MCP) but did not add streaming. Sampling is the mechanism by which an MCP server sends `sampling/createMessage` to obtain model output using the client's tokens. The proposal treated streaming as an out-of-scope follow-up. It observed that streaming could be important for some longer-running use cases or when latency matters, and that it would play better together with streaming support in MCP tools.